**Q: Finding a company is one thing, but how does Claude figure out who to contact there if I'm not paying for a contact database? I'm asking about the lead-finder skill in the Small Business plugin.**

Anthropic's lead-finder skill names four places for contact discovery without a data provider. The first is the company's own website, specifically its team and about pages. The second is public filings that name officers. Association member listings are the third, since they often include a named contact. The fourth is the company's responses to reviews, which are frequently signed by the owner. If none of these turns up a name, the skill has Claude keep the company and mark the contact unknown.